Ten is the maximum number of test users for trying an app's Claude-account login ahead of release. The order is test, verify the app's domain, publish for review, although organizations with invoiced billing and apps limited to the developer's own organization may skip verification and review. The limit of 10 testers applies to apps that use the beta feature Sign in with Claude.